How a Swift app authenticates to Claude through the beta Claude for Foundation Models package depends on its stage and architecture. A developer still iterating on the app uses `.apiKey`. A team that wants traffic routed through its own back end picks `.proxied`, and one that wants to release without operating any back end picks `.appAttest`, which relies on Apple's App Attest service. Whichever mode fits is supplied as the `auth:` argument when creating a `ClaudeLanguageModel`.